`<use_creative_backgrounds>`, one of the prompt blocks in `FRONTEND_AESTHETICS_GUIDE.md` from Anthropic's archived `riv2025-long-horizon-coding-agent-demo` repository, finishes with two pieces of advice for Claude. The first concerns performance: "Prioritize CSS-only implementations using transform/opacity for performance." The second is the guide's design judgment that one sophisticated background creates more impact than multiple competing elements.